**Telling Claude about a tool you built**

To let Claude call your own tool through the Claude API, you supply a label for it, a thorough plain text account of its purpose, timing and behavior, and a JSON Schema object stating which parameters it takes. Those three pieces are `name`, `description` and `input_schema`. Sample inputs can be added in `input_examples`, which is optional. The finished definition belongs at the top level of the request, inside the parameter called `tools`.